`parentSettingsBehavior` is a key in Claude Code managed settings, the administrator policy for Claude Code, and it affects how that policy combines with the Claude Desktop policy. On a machine that had managed settings before the change, an administrator adding a key for Claude Desktop on third-party (3P) puts the new key into the existing settings and does not touch `parentSettingsBehavior`. If it is set, it keeps its value, and if it is unset, it stays unset.